**Is `cited_text` a summary or the original wording?**

*Experienced with RAG, new to Claude's search result citations. Is `cited_text` a paraphrase? I'd like to line it up with what I sent.*

It is the original wording. In a `search_result_location` citation, which the Messages API returns when Claude cites a `search_result` block, `cited_text` holds the complete text of the cited block or blocks, concatenated. It equals the contents of `content[start_block_index:end_block_index]` joined together, where `content` is the array of text blocks in the search result you sent and the end index is exclusive.

For instance, with `start_block_index` 1 and `end_block_index` 3, `cited_text` consists of the second and third blocks' text. With 0 and 1, it is the first block in full.